With Resumable Messages enabled, a Claude API web search request that stops on `stop_reason: "pause_turn"` is continued through the resumption token of that paused response. Resumable Messages are in beta. A continuation request that enables the feature but carries no token can be rejected with a 400 error. Resuming by token also changes the search cap: the tool's `max_uses` then applies to each request and not to the whole turn, so the turn can make more calls than that number.